**Q: My config template uses `0` to mean "unlimited" for both the turn limit and the budget in the Claude Agent SDK. That's fine, right?**

It's fine for one of them. The two caps treat `0` differently:

- **`maxTurns` (TypeScript) / `max_turns` (Python)**: `0` runs the session without a turn limit, exactly as if the option were unset.
- **`maxBudgetUsd` (TypeScript) / `max_budget_usd` (Python)**: the CLI rejects `0` as an invalid amount at startup, and the session never runs.

For no spend limit, leave the budget option out entirely, since both caps are off when unset. Change your template so that it omits the budget field instead of writing a zero into it.